**MCPB for filesystem, local tools, and hardware**

MCPB (MCP Bundle) is the `.mcpb` format that installs a local MCP server in Claude Desktop. Since that server runs on the user's machine, MCPB is preferred to a remote connector (a server hosted by the developer and reached over HTTPS) when the work calls for direct filesystem access for code editing and Git operations. It is also preferred for integration with locally installed tools such as Docker, IDEs, and databases, and for hardware integration and desktop application control.